Mireille runs the backend for a small online bookshop, and her product pages load slowly during sales. She wants to put an in-memory store in front of her database to hold frequently read results, but she is unsure how to shape the stored data or keep it fast as traffic grows. She already uses Redis and would like guidance on doing it properly.

The Claude plugin marketplace lists a plugin aimed at this kind of work: Redis Development, found under the slug `redis-development` at claude.com/marketplace/plugins/redis-development. It supplies Redis development best practices in five areas: data structures, the query engine, vector search, caching, and performance optimization. Mireille's questions fall under three of them, since she needs to choose data structures, design a cache, and tune performance. If she later adds similarity search over book descriptions, the same plugin covers vector search as well.